Two versions of a language-learning app are being compared, one on Claude Sonnet 5.6 and one on Claude Opus 4.8. Both stream from the Claude API with `display: "summarized"`, which returns a summary of the reasoning, and both send the `thinking-token-count-2026-05-13` beta header. The counter of reasoning tokens moves in the first version and stays at zero in the second.

The difference comes from the pairing of model and `display` value. The header adds `estimated_tokens`, an approximate count of reasoning tokens, to `thinking_delta` events. Claude Opus 5.6 and Claude Sonnet 5.6 provide it whatever `display` is set to. Every other model, Claude Opus 4.8 included, provides it for all values apart from `"summarized"`.

To get a counter in the Claude Opus 4.8 version, the developer must use a value other than `"summarized"`. Otherwise that version can show the summary and hide the counter. The feature is in beta.